**Validating `url` in a `navigate` handler**

`navigate` loads pages for Claude's browser use tool (`browser_toolset_20260801`), and your handler decides what is allowed. Accept `"back"`, `"forward"` and `"reload"`, treat a URL with no scheme as `https://`, then parse it and return an error result for any scheme besides `http` or `https`. Use a URL parser, not a string prefix. The Claude API doesn't filter these URLs. A Python sketch follows, where the executor turns the exception into an error result:

```python
from urllib.parse import urlparse

def check_url(url):
    url = url.strip()
    if url in ("back", "forward", "reload"):
        return url
    if not urlparse(url).scheme:
        url = "https://" + url
    if urlparse(url).scheme not in ("http", "https"):
        raise ValueError("scheme not allowed")
    return url
```